**Which response fields should my shell script log to track prompt cache hits on the Claude API?**

Log two fields from the `usage` object of the Messages API response: `usage.cache_creation_input_tokens` and `usage.cache_read_input_tokens`. These are the fields for verifying prompt caching on requests that carry `cache_control`. The first reports input tokens for cache creation, and the second reports input tokens for cache reads. With the JSON from your curl call captured in `$response`, extract them with `jq`:

```bash
cache_created=$(echo "$response" | jq -r '.usage.cache_creation_input_tokens')
cache_read=$(echo "$response" | jq -r '.usage.cache_read_input_tokens')
echo "created: $cache_created, read: $cache_read"
```

Avoid `grep` or `sed` for this job. JSON strings can contain any character, and regex parsing breaks on quotes, escapes or multi-line content.